The Motherboard connector gives Claude read-only access to a company's workspace in Motherboard, a service knowledge platform for field service teams. Once it is connected, users can ask Claude questions about their own operation. The answers are grounded in the company's records, which include service tickets, equipment records, SOPs (standard operating procedures) and service manuals held in that workspace.